The NetSuite AI Companion plug-in, which is compatible with Claude, comes with a skill named `netsuite-ai-connector-instructions`. It also has a dependency: the NetSuite AI Connector Service is required in order to access NetSuite data. The skill is included with the plug-in, while the NetSuite AI Connector Service is stated as a requirement in the plug-in's Claude marketplace listing.